**Q: The sample tasks on Claude's overview page only use Google and Microsoft office apps, right?**

A: No, the range is wider. The sample tasks on Anthropic's Claude product overview page do use Google Calendar, Gmail, Google Drive, Microsoft Word, Microsoft Excel and Microsoft PowerPoint, but they also show Slack for reading and posting messages, Amplitude and Google BigQuery for web and channel numbers, Salesforce for account history and usage exports, Gong for call transcripts, CourtListener for verifying case citations, and Everlaw for documents tagged to a witness. The demos are shown running on "Opus High," the label that appears after each prompt.